Camille uses Claude Code with Claude Haiku 4.5 to regenerate boilerplate files. She tells it to replace `README.md` outright with new text, and the attempt ends in an error, even though the file exists and she can edit it herself.

The cause is a read-first rule in the Write tool, which creates a file or overwrites one with full content. With Claude Opus 4.6, Claude Haiku 4.5, and older models, Claude must always have read an existing file in the current conversation before overwriting it. A Write to an existing file that hasn't been read fails with an error. A read from some earlier conversation doesn't count. Camille's fix is to have Claude read `README.md` first and then overwrite it. The requirement concerns existing files that are being replaced.